Hours of editing trust policies haven't helped a developer on a board-game rules assistant. **Test setup** still begins with "Anthropic could not assume the verify role", and other checks say a role "must have the setup template's trust policy". The bucket has never passed, and one role is called `anthropic-efs-ingest`.

With Enterprise Frontier Safeguards (EFS, in beta) customer-owned storage on Claude Platform, that combination points to an earlier setup file. Anthropic doesn't accept a new bucket whose roles have fixed names, and changing the roles won't make the test pass. Start over:

1. Delete the storage destination in the Claude Console.
2. Use **Connect storage** again with a new bucket name and the dialog's file or values. With Terraform, work in a new folder and don't apply in the earlier one.
3. Remove the earlier roles only if no other bucket uses them, then delete the unused bucket.